"Which string goes in `betas`?" asks a Python developer whose veterinary-supply shop keeps order lookups on an internal Model Context Protocol (MCP) server. The route from Claude to that server is up, and only the request is left.

That route is an MCP tunnel on Claude Platform, a research preview that connects a workspace to private MCP servers. Using it from the Messages API requires one of three beta headers: `mcp-client-2026-11-21`, `mcp-client-2026-09-15` or `mcp-client-2025-11-20`. The request must be made in the workspace where the tunnel was created.

```python
client = anthropic.Anthropic()

response = client.beta.messages.create(
    model="claude-opus-5-6",
    max_tokens=1000,
    messages=[{"role": "user", "content": "List today's open orders."}],
    mcp_servers=[
        {
            "type": "url",
            "url": "https://orders.YOUR_TUNNEL_DOMAIN_HERE/mcp",
            "name": "orders",
        }
    ],
    tools=[{"type": "mcp_toolset", "mcp_server_name": "orders"}],
    betas=["mcp-client-2025-11-20"],
)
```

The Tunnels API has its own separate beta, `mcp-tunnels-2026-06-22`.